**Testing an AI model on familiar work**

A restaurant owner who uses AI to write weekly supplier emails had read that models flatter, ramble and over-hedge, but she could not tell whether any of that touched her own results.

An exercise called "Fingerprints on Your Own Work," in Claude Academy's course on AI capabilities and limitations, fits her situation. Fingerprints are the predictable habits that training leaves on a model. She picks a task that she has actually run through AI before and for which she has a clear sense of good output. First she prompts it as she normally would and saves the result. Then she runs slight variations and watches what changes: one opens with a wrong assumption to test for sycophancy, and one compares answer lengths to test for verbosity. A caution test in a gray area is optional.